Asked by colleagues where she draws her lines on AI, an art teacher realizes she has opinions but nothing written down. She is also tired of trainings that end without touching her actual workload.

Both gaps are handled in the Claude Academy course "AI Fluency for pK–12 educators." Learners draft personal ethical commitments and an AI value document grounded in their own values, which gives her a written position. The final part, "Putting it all together," has 1 lesson in which she runs a complete end-to-end 4D workflow on a real task from her own work. That workflow brings together all four competencies of the 4D Framework: Delegation, Description, Discernment and Diligence. She might choose the unit plan she already has due. Afterward she plans her next steps and earns a completion badge.